Switching the `order` value is no way around a busy-server 429 on a very large session transcript, because the Compliance API might return it in either order. Recovery means waiting out the `retry-after` seconds and resending with nothing changed, including `page` (or its absence), each time the error repeats. The error code is `transcript_read_server_busy`, and its only origin is `GET /v1/compliance/apps/sessions/local/{session_id}/messages`, the messages endpoint for local sessions, which run on users' machines.